`openshell-policy/` is a directory of the self-hosted sandbox demos in the anthropics/claude-quickstarts repository, under `managed-agents/self-hosted-sandboxes/`. It extends the `openshell/` demo, which runs each Managed Agents session in an NVIDIA OpenShell sandbox. Its `start.sh` runs `openshell/on-work.sh` with a hook set, and that hook decides the policy for each session:

```
ON_WORK_HOOK=openshell-policy/dispatcher/hook.sh
```

Because it builds on the base demo, `openshell/` has to be working first. The OpenShell, Docker and gateway checks for `openshell/` all apply here as well.